**Q: I use an MCP client that isn't one of Anthropic's apps. Is the Claude Academy server locked to Claude, or can I wire it up? I don't know what config it wants.**

You can use it from other Model Context Protocol (MCP) clients. The Claude Academy server is a standard Streamable HTTP server. For the configuration, open this address in a browser:

```
https://academy.claude.com/mcp
```

It returns a ready-to-paste JSON configuration snippet for your client. The server is read-only and anonymous, so there is no token or sign-in to set up. Once connected, it provides its four tools: `search_academy`, `get_content`, `list_content`, and `show_content`.